Tomás, a database developer, blocked sandboxed commands from reading `~/.pgpass` months ago. After he opened up file access in the Claude Code sandbox for a build job, a command read that file without complaint.

The cause is `sandbox.filesystem.disabled`. When it is `true`, filesystem isolation is off and Claude Code stops enforcing these limits:

- `denyRead`, `denyWrite`, and `ask` entries, which block reads, block writes, or require approval for paths
- deny entries in `credentials.files`, including `mask` entries that fell back to denying
- the list of locations hidden by default

Two protections survive: `credentials.envVars` entries and applied `mask` entries keep working. To have his `denyRead` entry enforced again, Tomás returns the key to its default of `false`:

```json
{
  "sandbox": {
    "filesystem": {
      "disabled": false,
      "denyRead": ["~/.pgpass"]
    }
  }
}
```